**Q: We negotiated terms in a letter of intent months before signing, and I suspect the final lease drifted. I've heard CREparser Lease Abstraction can compare the two. Is that correct?**

Yes. CREparser Lease Abstraction, a connector that can be added to Claude, checks a letter of intent (LOI) or a term sheet against the signed lease. Its marketplace listing says the check flags two kinds of thing. One is every term that deviates, where the lease departs from what the LOI or term sheet said. The other is every right or obligation the lease adds that the LOI never mentioned. The comparison the listing describes thus covers new provisions as well as changed ones. The connector's tool list includes `loi_validate` and `loi_show`.